The belief that "eventually all of software was going to flow through models" was the premise behind a coding product whose development began at the end of 2022. That product was Cursor, an AI coding platform. Both the premise and the start date come from co-founder Michael Truell, who gave them in a customer Q&A published by Anthropic.